**Funny thing: in my terminal, Claude Code's auto mode asks me before a scary `rm`, but in the VS Code chat panel the same command just gets refused. Why the difference?**

It depends on whether the terminal prompt is available. For a critical-path removal (an `rm` on a target Claude Code treats as critical) that the auto mode classifier doesn't decide, `auto` mode asks you in the terminal, with a time limit. Where that prompt isn't available, it denies the command by default:

- outside the terminal: the VS Code extension's chat panel, the Desktop app, a `-p` run, or an Agent SDK session
- for an in-process teammate or a subagent started in the background

The time limit and the denial outside the terminal apply from Claude Code v2.1.281 onward.